The prompt in Claude Academy's "Create on-brand content" use case is copied into Claude Cowork with the working folder, which holds the brief and brand guidelines, selected:

```
Draft the content set for this campaign: a blog post, landing page copy, a three-email sequence, and ad copy in three lengths. Hold our voice and the approved messaging exactly, and note anywhere the brief was thin so I know what to fill.
```

It requests four asset types, fixes the voice and messaging, and asks Claude to report gaps in the brief.